**Q: Help, a bunch of my older Claude Code conversations disappeared from the list in VS Code! Can I get them back all at once?**

Check the Archived sessions group, because the Claude Code VS Code extension can archive inactive sessions automatically. Version 2.1.277 (September 18, 2026) added an "Unarchive all" action on that group, which lets you unarchive its sessions together.

The same release added a notice for when inactive sessions are archived automatically. It is a one-time notice, so don't count on seeing it each time sessions are archived.